**Choosing between a poller process and a single work item**

Code that serves a self-hosted environment either keeps polling the work queue or handles one item that another component has claimed. For the second case, the Anthropic TypeScript SDK offers `.handleItem()`, which reads the `ANTHROPIC_*` env vars and is what `runner/runner.mjs` uses in the claude-quickstarts Vercel demo. For the first case there is the long-lived `.run()`, shown there with a client built as `new Anthropic({ authToken: environmentKey })` and an `AbortController` signal aborted on SIGTERM. Both are forms of `client.beta.environments.work.worker(...)`, whose options include `environmentId`, `environmentKey`, `workdir` and `signal`.